**How to report recent activity in an alts brief**

These steps follow the /alts-brief skill from Anthropic's Claude for Financial Advisors plugin, which has Claude brief an advisor on a client's alternative investments using reads of iCapital, Addepar and CAIS.

1. **Set the lookback window.** This is the period over which recent capital calls and distributions are reported. The default is the time since the last brief, or the trailing 12 months when this is the first brief. If it is unclear which applies, use the trailing 12 months, state that where the activity appears, and put the question in the brief's close. The brief is not held for the answer.

2. **Give each part of the read its own window.** Only recent activity uses the lookback window, which ends at the advisor's cutoff date if one was given. Commitment, called-to-date, paid-in, unfunded, each position's cumulative cash flows and the platform's performance metrics are inception-to-date. Net asset value (NAV) is the latest that the platform reports.

3. **Collect cash flows per position.** The categories are contributions, distributions, subscriptions, redemptions and remaining unfunded commitment.

4. **Classify by transaction type.** A positive or negative amount is not a reliable indicator of direction in this data, so the type decides what a transaction is.

5. **Sort by trade date.** Activity may arrive ordered by when it was last edited, so the sort comes before anything is labeled "recent".

6. **Name the fund with the largest share of remaining unfunded commitment.** The skill singles it out because it is the fund most likely to generate the next capital call.